**`docker compose`, `openssl` and `ant`: software on the host**

`docker compose`, `openssl` and the `ant` CLI all have to be present on the machine that runs the self-hosted Claude Managed Agents Compose stack. The first means the latest Docker Engine with the Compose plugin, not the older `docker-compose`. `openssl` generates the secrets in `.env`, and `ant` creates agents and starts sessions. For hardware, the host can be x86-64 or Arm with at least two CPUs. A smaller host needs `CMA_SANDBOX_CPUS` set to its CPU count when `.env` is created.